A customer experience manager has been asked what her team might show after roughly half a year with an AI support tool, and she looks for a comparable timeline. Anthropic's case study of Assembled reports one for Honeylove, which used Assembled Assist, Assembled's AI agent and copilot that relies on Claude. After 5 months, Honeylove's solves per hour increased by 54% and its escalations decreased by 20%. CSAT, a measure of customer satisfaction, increased by 18% for AI-powered responses. That last figure applies to AI-powered responses in particular, so the manager should quote it with that qualifier. The case study presents these numbers as productivity and efficiency benefits for Honeylove.